Should a Claude app split its work across a team of models to get the same quality for less money? Measured comparisons from eval-driven cost-reduction searches say no: in every one, each team shape lost to one strong model set to the right effort level, with cost and eval score judged together. That joint view of spend against score is called the cost-score plane. The results describe representative benchmark evals and should be checked again on your own.